With Claude Tag, a Slack channel can have Claude reply automatically, without anyone @-mentioning it, or it can have those automatic replies turned off. The choice is made for one channel at a time on that channel's Configure page on claude.ai. Channel members can change it unless an admin restricts editing, and channel managers can change it for their assigned channels. The control to look for is named **How Claude participates**.